**Which Go SDK release brought Claude Managed Agents to Amazon Bedrock?**

A Go team that wants to use Claude Managed Agents on Amazon Bedrock, and is checking which SDK release first covered that combination, should look to 2026-12-01. On that date anthropic-sdk-go, the Anthropic Go SDK, shipped version 2.17.0 with Bedrock support for Managed Agents. Anyone tracing the `storage_not_ready` error code will find that it entered the SDK in this release too.